**Our corporate launcher cleans the environment and forwards only the flags it recognizes before starting Claude Code. Seems tidier. Any problem for people resuming host-saved sessions from Claude Desktop on Amazon Bedrock?**

Yes, change that. A launcher used with `/resume` on an SSH host must pass on every option and environment variable that it receives. The one exception is the credential that the launcher sets.

Some of those options and variables hold the session to Amazon Bedrock. Some keep the Claude Code engine from using a system prompt or tool definitions that the session file records. Claude Desktop can't always tell if a launcher drops them, so a session that appears to resume normally doesn't show that your launcher is passing everything on.